# Reviewing a Draft MCP Pre-Review Request

A working group lead drafted notes for an entry in the SEP review queue, the list of Model Context Protocol (MCP) specification proposals (SEPs) that release managers maintain. A colleague commented on each line.

> *Request type: pre-review. The draft is in our working group repository.*

That works. A pre-review entry may link to an early proposal wherever it is hosted, including a working group or extension repository.

> *We must wait for a SEP number and group approval first.*

Neither is required yet for a pre-review.

> *No sponsor is assigned.*

The entry lists a sponsor only if one is assigned. It also records the proposal link, the sponsoring group and its representative, the request type, the readiness date, roadmap alignment and the target review cycle.

> *A good pre-review gets us into the next release.*

It does not. A pre-review, which a working group lead or Core Maintainer requests, covers direction, dependencies and major concerns while the proposal is incomplete. Authors get feedback, without approval or a reserved release slot.

> *We are on the roadmap, so we go first on the agenda.*

Only among pre-reviews. Agendas for the regular Core Maintainer meetings, where formal reviews happen during the review window, put proposals ready for formal review ahead of pre-reviews. Roadmap alignment then sorts each group, and the oldest readiness date breaks ties. Release managers log the reason for any exception in the queue.

> *If we are bumped, we lose our date.*

A deferral caused solely by a full agenda leaves the readiness date unchanged. A new date is assigned when a proposal returned for substantive revision is resubmitted.